Response length calibration is how Claude Opus 4.8 decides how much to write. The model estimates the complexity of the task and sizes its answer to that estimate, with no fixed verbosity as a default. The usual result is shorter answers on simple lookups and much longer answers on open-ended analysis.